If a validator can tell good output from bad, there is no need to pay for deep thinking on every task up front. Send everything through the Claude API cheaply, let the validator (or tests, or a checker) flag the misses, and spend more only on those. Anthropic's coding runs put the total, wasted first attempts included, at slightly more than half the cost of the higher setting everywhere, with the pass rate held or marginally improved. Savings are the motive, the check itself must be budgeted, and failed tasks take twice as long. The technique is re-running failures at higher effort, using `output_config.effort` where available.